A cleanup job on Claude Platform on AWS might enumerate message batches, check one, stop it and remove it. Enumerating (`GET /v1/messages/batches`) calls for the IAM action `ListBatchInferences`, and checking a batch calls for `GetBatchInference`. Stopping (`POST /v1/messages/batches/{id}/cancel`) maps to `CancelBatchInference`, while removal (`DELETE /v1/messages/batches/{id}`) maps to `DeleteBatchInference`. The job never submits a batch with `POST /v1/messages/batches`, so it has no use for the fifth batch action, `CreateBatchInference`.